**We track what each Claude model was shown and rebuild `messages` from that log on every handoff. Now there's a `predecessor_missing` finding. Connected?**

Very likely. Rebuilding the history per model, like stripping `thinking` blocks on a switch, removes blocks from the conversation. Each block's signature records the previous thinking block and the conversation before it, so removal is an edit and causes a prefix break. It is reported as `predecessor_missing` when the blocks came out of the middle. The deleted reasoning is also gone for good when the conversation returns to the model that wrote it.

Stop stripping and stop rebuilding. Keep one stored history with the thinking blocks intact and send it each time. The Claude API already leaves out any block the current model cannot read, so the filtering in your harness is unnecessary.